**Reviewing a pull request: a teammate hardcoded `claude-fable-5` in a brand-new service. Worth a comment?**

It deserves a comment, though nothing is broken. Claude Fable 5 is still available, so the ID points to a model you can use today. It is, however, the legacy Fable model. The current one is Claude Fable 5.2, and Anthropic's recommendation is that developers on Claude Fable 5 consider migrating to it.

For a service with no existing behavior to preserve, ask your teammate whether there is a reason to start on the older version. Anthropic publishes a migration guide covering what changes when moving from Claude Fable 5 to Claude Fable 5.2.